**Reworking `add_results` and the waits for a multi-message chat**

`add_results` handles only tool results in the sample Python async tool loop for the Claude Messages API. Supporting more user messages takes three changes:

1. Store the user's text apart from the results.
2. Let `add_results` build each `user` message, with the text placed after the results.
3. Stop waiting when the user sends a message, both while a `wait` call is held unanswered and after Claude ends its turn with a call still running.